The Ironclad and NetSuite connectors give Claude Cowork direct access to the systems used in contract to ledger extraction, where ASC 606 fields move from contracts into a revenue recognition intake sheet. Ironclad lets Claude read executed contracts, including amendments and order forms, straight from the contract lifecycle management system (CLM). NetSuite lets Claude populate the rev-rec schedule and check what has already been booked for the customer. The user adds one connector per tool Claude should use and controls permissions and access.